**Q: Abstract categories don't do much for me. Did Anthropic give any down-to-earth examples of what Claude could do with tools?**

It did. Anthropic's May 30, 2024 announcement of tool use, which lets the Claude 3 models interact with external tools and APIs, paired each use case with an illustration. For data extraction, Claude could pull names, dates, and amounts from invoices to reduce manual data entry. For structured API calls, teams could self-serve common actions like "cancel subscription" with simple commands. Database and web API lookups could answer customer inquiries in support chatbots. Automation through software APIs could save time and minimize errors in data entry or file management. Finally, multiple Claude subagents could find the optimal meeting time based on attendee availability.